Claude Code is a tab in the Claude app, labeled "Code", or a terminal command, rather than a platform to learn. Installing the terminal version takes about two minutes. For people who say "We do not have time to learn another tool," the Claude Code champion kit suggests opening the "Code" tab or doing the terminal install, then trying one real bug. If Claude Code does not return value within the first session, it is reasonable to set it aside.